**I just sent my first batch with `POST /v1/messages/batches` on the Claude API and got a 200, but I don't see any of Claude's replies. What did I get back?**

You got a Message Batch object, which describes the batch rather than holding the model's answers. It has ten fields. `id` identifies the batch, and `type` is always `"message_batch"`. `processing_status` reads `in_progress`, `canceling` or `ended`, while `request_counts` tallies the requests by status. Five fields are timestamps: `created_at`, `expires_at`, `ended_at`, `cancel_initiated_at` and `archived_at`. The last one, `results_url`, is where the replies show up: a link to a `.jsonl` file that is specified only once processing ends. Processing starts as soon as the batch is created and can take up to 24 hours.